**Q: I called `GET /v1/organizations/plugins/{plugin_id}/versions/{version}` on Claude Enterprise expecting the plugin's files. Is that the download endpoint?**

Not quite. That request looks up a single version. To download the files, append `/content`:

```http
GET /v1/organizations/plugins/{plugin_id}/versions/{version}/content
```

The Plugins API has two more endpoints for versions, both on the collection path. `GET /v1/organizations/plugins/{plugin_id}/versions` returns the plugin's version history, which is where you see what versions exist, and `POST` to that same path uploads a new version. With an Enterprise Admin API key, the three `GET` calls accept the `read:plugins` scope and the upload accepts `write:plugins`.